The identity team at a car-rental company registered an OAuth client for the fleet-support agents and handed over a client ID and a secret. Their token endpoint won't issue model-proxy tokens to a caller that doesn't present them.

On a self-hosted Claude Managed Agents server with `inference.provider: gateway` and `inference.credentials.supplier: oauth_exchange`, `inference.credentials.exchange.auth.type` sets how the server authenticates to the token endpoint. For a client secret, choose `client_secret_basic` or `client_secret_post`. Either one requires `exchange.auth.secret_file`, which is the path of a file holding the secret. Setting `exchange.auth` at all also makes `inference.credentials.exchange.client_id` required.

```yaml
inference:
  credentials:
    exchange:
      client_id: fleet-agents
      auth:
        type: client_secret_basic
        secret_file: /etc/cma/client-secret
```

The exchange still needs its `token_url` and `grant_type`, which this snippet leaves out.